**A warning that appears in the preview but not in the letter**

So that nobody sends a cease-and-desist draft unreviewed, the plain-text version shown in chat ends with a note: it is a draft for attorney review, it is not ready to send, and a licensed attorney must review it, edit it and take professional responsibility first. That note is removed from the Word file, which is written only after the draft has been revised in chat. Claude receives this sequence from the cease-desist skill, part of the ip-legal plugin in Anthropic's claude-for-legal repository.